**Why would I bother testing a grant with no vault attached? And what counts as a pass?**

It's the second of two paired tests for a workload authorization grant (beta) in self-hosted Claude Managed Agents. In the first, start a session with only the vault that holds the `wag` credential and ask for an MCP tool. Confirm the tool call if it waits. That test passes when the session's events include `agent.mcp_tool_result` with the tool's answer.

Next, repeat the test without a vault. This time the pass is an error: a `session.error` event must show `no credential is stored` for that MCP server's entry. Both results are required before agents rely on the grant.